# Overview and depth in one diagram: Claude's interactive process flowcharts

Process documentation has to serve readers who want the shape of the whole system and readers who want the particulars of one stage. Claude addresses both when it turns written procedures into a flowchart. Through conversation it charts where decisions are made, which alternative routes exist and how volume splits among them, replacing pages of dense text with a single view.

**Width carries the volume.** One format Claude can produce is the interactive Sankey flow diagram, in which each route is a flowing band and a wider band means more volume. In a customer onboarding process, the most common route appears as the widest band, alternative routes as narrower ones, and the exit path where customers drop off can be a thin strand. The format fits any question about how customers distribute across primary, alternative and exit paths.

**Cards hold the detail.** Each phase of the process can be a clickable card. Opening one reveals the documentation behind that phase, including:

- the full process overview and qualification criteria
- key activities and deliverables
- common issues and success factors
- timeline and resource requirements

**Depth can be uneven on purpose.** When one phase is drawn too coarsely, Claude can expand that part alone. The follow-up message names the missing steps and asks for the remaining sections to stay at their current level of detail. An implementation phase, for instance, could grow to include a sandbox setup, a data mapping session and training, while the sections around it remain as they were.